**How to add limits to a Claude API agent loop in Python**

These steps bound runaway tasks without cutting off healthy ones.

**Step 1: give `max_tokens` headroom.** This parameter is a hard cap on what the model emits in one turn. Since the model can't see it, a smaller value doesn't necessarily make it write less. With thinking on, reasoning and tool calls count toward the cap together with text, so a low setting may end the request before an answer exists. Choose a value that real answers don't reach.

**Step 2: treat a hit as a failure.** Handle `stop_reason: "max_tokens"` as you would an error.

**Step 3: cap the calls and warn the model.** A turn cap in your code is a crude guard against a loop that never records an answer. The Claude Cookbook's version ends the loop at `TURN_CAP`, which is 16 calls, and sends a last-call message after call 15:

```python
while len(calls) < desk_agent.TURN_CAP:
    ...
    if len(calls) == desk_agent.TURN_CAP - 1:
        results = [f"{r}\n\n{desk_agent.TURN_CAP_MESSAGE}" for r in results]
```

The message tells the model that its next call is the last one, so that call goes to recording its best answer. Leave the message out and the cap ends the task in the middle of a lookup with nothing recorded.

**Step 4: use a clock for a deadline in seconds.** A task budget, the token allowance shared across a loop's requests, affects elapsed time only indirectly. When the requirement is measured in seconds, a clock shown to the model, with the elapsed time set against the limit, is the better fit.